**Briefing for product counsel: limits of the Launch Radar memo**

*Subject:* Launch Radar, the Claude Managed Agent template in Anthropic's anthropics/claude-for-legal repository that produces a weekly memo on upcoming launches. These warnings come from its README.

**What the labels mean.** The triage decides routing and is not a legal review. An item marked "Needs review" is one that a product counsel should look at. An "FYI" label is no assurance that the launch is fine, and a "skip" label is not clearance. Counsel should read the whole radar and not only the flagged entries, because launches that needed attention get lost among the un-flagged items.

**Calibration ages.** Risk classification uses the calibration in the plugin configuration, so a stale calibration yields a stale triage. New product lines, new regulators, new geographies and new third-party dependencies have to be added to the calibration before the radar can route on them.

**The keywords are opinionated.** The trigger keyword list sits in the `launch-watcher` system prompt and includes COPPA, HIPAA and AI vendor names, among others. The advice is to delete categories that don't apply, add domain-specific terms (FedRAMP, PCI, HITRUST, TCPA, biometrics, etc.), retune the severity thresholds against the calibration table and re-deploy after the changes. If the product surface doesn't match the defaults and nobody retunes before the first run, the memo will miss the cases that it was built to catch.

**Full reviews happen elsewhere.** When a launch needs a full legal review memo instead of a radar entry, the orchestrator does not draft it inline. It emits a `handoff_request` for the `launch-review` skill, which runs in a fresh session, and `scripts/orchestrate.py` routes the request.